Directory sync (SCIM) might show `current_value` `Off` against `desired_state` `On` and still count as a pass in a Compliance API Security posture response, provided an accepted risk is in effect. Its `status`, `failed_check_accepted_risk`, reveals why, and `attested_accepted_risk` does the same for manual controls. An unreadable control is also easy to overlook: it carries `status` `not_evaluated` among the `descriptive` entries. Both cases disappear when a client looks only at `rating`.